**Two Entra registrations behind one Claude connector**

A Microsoft Entra setup for an MCP server can use one app registration for the OAuth client and another for the protected API. When such a server is connected to Claude as a connector, registering its URL on the API side isn't the only thing to verify. The developer also checks the client side: for the scope the API exposes, the client registration must hold an API permission with admin consent.